**On-call runbook: authentication errors from a service on federated Claude API credentials**

Use this runbook for services that call the Claude API through the Anthropic SDK with Workload Identity Federation, where the SDK exchanges the identity token (a JWT) stored at `ANTHROPIC_IDENTITY_TOKEN_FILE` for a short-lived Anthropic access token and caches it.

**Step 1: place the failure on the refresh schedule.** The SDK has two refresh points, both counted back from the cached token's expiry.

| Point | Time | When it goes wrong |
|---|---|---|
| Advisory refresh | Expiry minus 120 seconds | If the token endpoint is unreachable, the cached token stays in service; it is good for roughly 90 more seconds |
| Mandatory refresh | Expiry minus 30 seconds | A failed exchange produces an error, because the cached token is too near expiry to be safe |

An endpoint that is unreachable at the advisory point does not interrupt requests at that moment. An exchange that still fails at the mandatory point does surface as an error.

**Step 2: read the failure reason.** Open the authentication history page in the Claude Console at `platform.claude.com/keys/workload-identity?tab=history`. The reason `jti_reused` means that the presented JWT had been exchanged before. Identity tokens that include a `jti` claim are single-use by default.

**Step 3: for `jti_reused`, check two causes.**

- *Stale file.* The SDK reread the token file for a refresh and found the same JWT that it had used last time.
- *Restart.* The process came back up and presented a token that it had already exchanged.

**Step 4: repair rotation.** The file needs a new JWT ahead of every refresh. Rotate it well within the lifetime of the minted Anthropic token so that the file stays ahead of the schedule in step 1.